**Q: I'm using `ant` with Claude in Microsoft Foundry and want to sign in through Microsoft Entra ID, no API key. I assume the CLI renews the token like it does for Google Cloud?**

It doesn't. The `ant` CLI keeps a Google access token fresh, but it does not refresh a Microsoft Entra ID token for Foundry. To use Entra ID in place of a Foundry API key, get an access token with the `az` command and export it:

```sh
export ANTHROPIC_FOUNDRY_AUTH_TOKEN="$(az account get-access-token --resource https://ai.azure.com --query accessToken -o tsv)"
```

When that token expires, run the same line again to set a new one. You still name your resource as usual, with `ANTHROPIC_FOUNDRY_RESOURCE` or the `--foundry-resource` flag.